Three weeks of work by one engineer was enough for a rebuild that Sachin Malhotra estimated would have needed closer to a quarter a year before. The outcome costs more to operate, he wrote in September 2026, but scaling it and profiling its memory are far easier than with the earlier single-process version. That rebuild was the distributed redesign of the test selection service Anthropic uses to pick tests for each change.